**Sizing the move from `0.x` to v1 of the Anthropic Python SDK**

Before sprint planning, engineering lead Kwame must estimate how long upgrading his team's tutoring app will take. He needs to know which parts of the code to inspect.

Version 1 of the Anthropic Python SDK has these breaking changes relative to `0.x`:

- The HTTP layer is built on `httpx2` in place of `httpx`.
- `.with_raw_response` returns the new response classes, `APIResponse` and `AsyncAPIResponse`.
- The legacy Text Completions API is removed.
- Deprecated request parameters, type aliases, exports, helper arguments and helper behaviour are removed.
- Header names are matched case-insensitively.
- Header values given as bytes no longer work.
- For Bedrock, a region is required and unknown streaming events are skipped.

Python 3.10 is also the new minimum. Kwame can match each item against the codebase, and `pyright` or `mypy` will flag almost all of them after the upgrade.